`StopRecording()`, `PauseRecording()` and `ResumeRecording()` in the `RecordingManager` class treat a missing recording helper differently. The class comes from the Windows Zoom Video SDK cloud recording example in the partner-built Zoom plugin in Anthropic's `knowledge-work-plugins` repository. `StopRecording()` fetches the helper if it does not hold one yet:

```cpp
if (!m_recordingHelper) {
    m_recordingHelper = m_sdk->getRecordingHelper();
}
```

The pause and resume methods make no such attempt and begin with this line:

```cpp
if (!m_recordingHelper) return false;
```